An advisor rushing between meetings asks for a welcome note to a dentist who may become a client, but he hasn't mentioned who will call the dentist back or how soon. In the prospect-intake skill of Anthropic's Claude for Financial Advisors plugin, that detail belongs in the section "Who You'll Hear From, and When" of the What-to-Expect Memo, a brief note that tells a prospect what was received and what follows. The skill tells Claude to ask the advisor for the actual next point of contact and the actual timeline. If the advisor hasn't given them yet, Claude is to ask before finalizing that part rather than leave a guess in place. The instruction rules out three things: inventing a turnaround time, inventing a name, and promising a specific outcome. The advisor should therefore expect a question and answer it with a real person and real timing.